An epidemiologist on a Max plan saved a key for a data service. Earlier, trying to get the connection working, she had also put the service's address on her list of permitted websites. Claude still makes its requests without the key.

Two settings deserve a check when Claude Science (beta) skips a saved API key. Both are in **Settings > Capabilities**:

1. Confirm that **Allow plugin-listed web requests** is on.
2. Remove the site from the allowed websites.

The second step undoes her earlier workaround, so the entry she added has to come off the list. On her plan she can make both changes herself. On Team and Enterprise plans, an Owner controls both settings, and a member with the same symptom has to ask the Owner.